**Q: Opus 4.7 seems to give me shorter answers to quick questions than Opus 4.6 did. Is that an actual change, and how do I get a consistent style?**

It is an actual change. According to Anthropic's April 16, 2026 guidance, Claude Opus 4.7 calibrates response length to task complexity and is not as verbose by default as Opus 4.6. Expect shorter answers on simple lookups and longer ones on open-ended analysis. If your use case relies on a specific length or style, Anthropic says to state that explicitly in the prompt. It found that positive examples of the voice you want work better than negative "Don't do this" instructions.